**Q: New to the platform. Before I choose a model I'd like to read what Anthropic has published about each one. Do I have to hunt for those documents individually?**

No, the Claude Platform documentation gathers them on a single index called Model cards, at https://platform.claude.com/docs/en/resources/overview. Each entry there links to a system card or a model card, which are the documents that describe Claude models in detail. The list reaches back to the Claude 2 Model Card and runs forward to the card for Claude Opus 5.6 and Claude Sonnet 5.6. Some entries cover one model, such as Claude Opus 4.8, while others cover a pair, such as Claude Fable 5.2 with Claude Mythos 5.2.